**Is there a way to make Claude process a prompt without generating anything?** *I just want the cache filled before users arrive.*

Yes: send a Messages API request with `max_tokens: 0`. The Claude API runs prefill, meaning it reads the input, writes the prompt cache at your `cache_control` breakpoint, and returns immediately. The response carries `content: []`, `stop_reason: "max_tokens"` and a populated `usage` block.

This is called pre-warming. Send it at startup or on an interval, and the first real request avoids the latency of a cache miss. The normal cache-write charge still applies. The setting returns an `invalid_request_error` when combined with `stream: true`, `thinking.type: "enabled"`, `output_config.format`, or a `tool_choice` of `{"type":"tool"}` or `{"type":"any"}`, and inside a Message Batches request.